**Tool call `input` on Claude Opus 5.6**

The `input` of a tool call (`Input` in C# and Go) holds the parameters the model passes to a tool. Claude Opus 5.6 might escape Unicode characters or forward slashes in it differently from Claude Opus 4.5 and 4.1, so read it with a standard JSON parser. One more difference applies only when coming from Claude Opus 4.1: string parameters retain leading and trailing newlines, so review any tool that does exact string matching.